# Questions and answers: one-value enums in the Claude API Ruby SDK v2

Ruby SDK v2 uses Claude API version `2026-10-21`. It declares required one-value fields, nearly all the `type` of a Managed Agents class under `Anthropic::Beta`, as constants and removes their enum modules.

**What replaces a removed constant?**
Its symbol replaces it.

```ruby
# Before
event.type == Anthropic::Beta::Sessions::BetaManagedAgentsAgentMessageEvent::Type::AGENT_MESSAGE

# After
event.type == :"agent.message"
```

**Can `type` be left out of a request?**
That depends on how the request is built. A model instance has a default for `type:`, and so does `client.beta.sessions.resources.add`, so both can omit it:

```ruby
Anthropic::Beta::Sessions::BetaManagedAgentsTextBlock.new(text: "Hello Claude!")
```

A hash must still carry `type`, exactly as before the upgrade:

```ruby
client.beta.sessions.events.send_(
  session.id,
  events: [{type: "user.message", content: [{type: "text", text: "Hello Claude!"}]}]
)
```

The PHP SDK treats array requests the same way: they are unchanged and keep `'type'`.

**Why does Sorbet reject `.new(type: "text")`?**
Sorbet, the Ruby type checker, previously saw the alias `Type::OrSymbol`, which permitted a `String`. That alias and `Type::TaggedSymbol` disappeared with the enum modules, and the fields are typed `Symbol`. Pass `:text` or remove the keyword.

**What changes for RBS signatures?**
Each affected class loses its `type_` alias, and the field's type is the literal itself, such as `:text`.